Making OAuth sign-in work through an MCP tunnel in Claude Enterprise without editing metadata documents takes an Owner and a new custom connector, of type **Web** if the dialog asks. It's created in claude.ai under **Organization settings > Connectors**. The MCP server's tunnel hostname plus its path serves as the URL, followed by a name and authentication settings. After choosing OAuth for **Sign-in method** and opening **Advanced** where it exists, the Owner looks under **OAuth client**. The collected values and any client ID are entered after switching on **Tunnel OAuth configuration**.